**Is it right that Cursor's evals engineer planned to leave Claude Fable 5 running unattended for days or weeks?**

Yes. As of Anthropic's July 2026 customer story, Nate Schmidt was still looking for Claude Fable 5's limits, and his next experiment was days-to-weeks runs to see how long the model could manage a back-end system unattended. Inside Cursor, the team was also using Claude Fable 5 to hunt performance bottlenecks and user pain points proactively rather than waiting for reports, and to build more sophisticated, closer-to-reality eval environments for measuring whatever comes next.